A shopper asks a grocery comparison app what oat milk costs at three stores. The reply from the Claude API requests three price lookups at once. The developer's loop was written to expect one, so it runs the first lookup, replies, and ignores the other two.

Claude can request multiple tools in a single response. For user-defined tools, which are functions that the app runs itself, each request appears as a `tool_use` block, and the app reports each outcome as a `tool_result`.

The loop needs two changes. First, it should go through the whole response and handle every requested call before continuing the conversation. Second, it should send all the results back in a single `user` message. For the oat milk question, the app runs three lookups and then sends one `user` message carrying three `tool_result` blocks.